A museum's audio-guide assistant sends Claude the same long catalog with every visitor question, and questions often arrive twenty or thirty minutes apart. The developer wants the stored catalog to last across those gaps. An old internal note says that the longer retention needs a special opt-in header, and his team avoids such headers in production.

The note is out of date. Prompt caching on the Claude API offers a 1-hour cache duration, long enough to span these pauses, and since August 13, 2025 that duration has not required a beta header. He can use the 1-hour duration for the catalog without adding a beta header for it, and any older code that sent one only for this purpose no longer needs it.